**Q: We'd like more than one Agent Proxy pod behind our Service. Is that supported, and does every pod need its own key?**

You can run Claude Code's self-hosted Agent Proxy (public beta) as one Kubernetes replica or as several, and the replicas can share one Agent Proxy key, so separate keys aren't needed.

The replicas do need matching configuration. A Claude Code session can reach any replica behind your Kubernetes Service or load balancer, so give every replica the same:

* interception CA (certificate authority) and listener certificate
* proxy settings
* secrets file
* request hook

If `/readyz` is your readiness probe, also omit the Service's `publishNotReadyAddresses` field when running several replicas.